Yuki builds the assistant for a toy store. Its add-to-cart function accepts whatever product id it is handed, and the quantity limit exists only as a sentence in the prompt. She wants limits that do not rest on wording.

The `/review-commerce-agent` command, part of the commerce-builder plugin for Claude Code, describes this finding as "A write takes any id; caps in prompt text". The `anthropics/commerce-agents` reference moves the enforcement into code with three things: seen ids, caps, and a lock. When a call is held, it names the gate, meaning the check in code that held it.

The implementation is in the role's `gates.py` and the state model in `types.py`, where the role is shopping or merchant. Rules 5–9 and 16 of the commerce-trust-safety skill cover the pattern. Converting this row would move Yuki's limit from the prompt into code.